**How an upload reaches a connector tool in Claude**

A remote MCP server that people add to Claude from the Connectors Directory can receive a user's file through the File Uploads and Downloads extension, `io.modelcontextprotocol/files`. The extension is experimental, may see breaking changes, and needs MCP revision 2026-07-28. An upload takes two calls of the same tool, and the bytes travel to the server's storage between them.

The first `tools/call` describes the file and carries none of its bytes:

```json
"file": {
  "id": "file-1",
  "name": "Q3 report.pdf",
  "mimeType": "application/pdf",
  "size": 41204133,
  "digest": { "algorithm": "sha-256", "value": "..." }
}
```

At this point the server confirms that the user may write to the destination, then checks the quota, the type and the size. A server that can accept the file holds off on running the tool and answers with an upload request, a result that asks Claude to send the file:

```json
{
  "result": {
    "resultType": "input_required",
    "requestState": "...",
    "_meta": {
      "io.modelcontextprotocol/files": {
        "uploads": [
          {
            "fileId": "file-1",
            "url": "https://upload.example.com/u/01JD3V7K2M?sig=...",
            "headers": { "Content-Type": "application/pdf" },
            "credentials": "omit"
          }
        ]
      }
    }
  }
}
```

Each entry in `uploads` is an upload target, an object that says where one file goes. Every file whose `size` is above 0 and that has no `data` (the extension's field for bytes in the call itself) gets one target.

Anthropic's servers deliver the bytes to the target. Claude then repeats the call with identical arguments, and only on this second call does the tool do its work.

The description from the first call is unconfirmed. The `digest` is the SHA-256 of the bytes, encoded in base64url without padding, and the server should depend on it only once it has verified it. No other field of the file argument can be assumed correct either.